**Q: Our traffic goes through a company gateway. I've seen "ZlibError fetching" in Claude Code, and in one long chat even `/compact` died with a 413. Has either been addressed?**

Both were improved in Claude Code 2.1.332. When a proxy or gateway cuts or damages a compressed response, the turn now ends with an error in plain words instead of the raw "ZlibError fetching" text.

The 413 case concerns long conversations behind a proxy or gateway that has a request size limit, where every message and `/compact` failed with a 413. Version 2.1.332 improved recovery for those conversations.